To see all 10 pre-set themes visually, a user looks at `theme-showcase.pdf`. The full specification of any one of them, covering palette hex codes and header and body fonts, is kept in that theme's file under `themes/`. Both resources belong to theme-factory, the skill in Anthropic's GitHub repository anthropics/skills that styles slide decks and other artifacts with color and font themes.